**Q: We're adding a practice area to our clinic through the legal-clinic plugin. That only affects intake, doesn't it?**

No, it reaches beyond intake. According to the customize skill in Anthropic's legal-clinic plugin (`/legal-clinic:customize`), adding a new practice area touches five commands:

- `/client-intake` routes matters of that type through the new template.
- `/draft`, `/memo` and `/client-letter` use the practice-area prompts.
- `/research-start` adds the corresponding Westlaw search terms.

The skill tells Claude to explain such downstream effects and confirm with you before writing the change to the config. It also tells Claude to flag a practice area that is turned on with no jurisdiction rules configured.